The `code-standards` skill of `code-quality`, the made-up plugin used as the standard example in the plugin-dev plugin's plugin-structure skill (anthropics/claude-plugins-official), lists four formatting rules. Indentation is 2 spaces for JavaScript/TypeScript and 4 spaces for Python. Lines may be at most 100 characters long. An opening brace stays on the same line, in K&R style. Spaces go after commas and around operators.